**Delete External Storage on `draining` storage (Claude API, beta)**

Delete External Storage returns a 400 for storage that it does not delete at once. On `draining` storage, that 400 can mean the delete started a removal that can't be undone. The way to check is to get the storage:

```
GET /v1/organizations/external_storage/{external_storage_id}
```

If `status.removal_started` is true, the caller deletes it again later to finish:

```
DELETE /v1/organizations/external_storage/{external_storage_id}
```

External Storage is the Claude API's name for a bucket registered from the organization's own cloud account.